Consider two scheduled runs in Claude Managed Agents (beta). One writes a report and emails it, and the other closes tickets in an outside system. The first still yields an artifact that a grader can score, as a dataset or PR would, so it retains `user.define_outcome` in `initial_events`. The second only alters external records and offers nothing to grade, which is why it starts with `user.message`.